**I'm new to this and my Zoom Windows SDK app just hangs at login. It prints this and gives up:**

```
[AUTH] Calling SDKAuth...
[AUTH] Waiting for callback...
[Still waiting after 30 seconds...]
ERROR: Authentication timeout
```

**Any idea what's going on?**

That output is the symptom the Zoom plugin's Windows message loop guide (in Anthropic's knowledge-work-plugins repository) associates with a missing message loop. After `SDKAuth` is called, the authentication result reaches your code as a callback, and the Zoom Windows SDK delivers callbacks through Windows messages. When the app isn't processing those messages, they pile up in the queue and are never dispatched, the callback never fires, and your wait ends in a timeout. The fix is to process Windows messages while you wait for authentication.